To give a generated type extra methods in Anthropic's Rust SDK, a contributor writes an `impl` block for it in the helper's own file. Helpers live in `src/helpers/`, which is written by hand. So are `src/platforms/`, `src/lib.md`, `examples/` and `README.md`. Under `src/credentials/` everything but `cache` is hand-written, and in `src/dispatch`, `src/error` and `src/telemetry` the hand-written code is the `custom` modules. This inventory is recorded in the `CLAUDE.md` file of the anthropic-sdk-rust repository.